**What the Bundle plugins endpoints do**

The Bundle plugins endpoints belong to the Claude Tag API, which is in beta and available only to Claude Enterprise organizations. They get and update the plugins of a Claude Tag Bundle, identified by its `capp_` ID. The get operation looks like this in the Python SDK:

```python
client = anthropic.Anthropic()

result = client.beta.organization.claude_tag.bundles.plugins.retrieve(
    "capp_011CZkZjLP1cWxj5EtMmdgbq"
)

for plugin_id in result.plugin_ids:
    print(plugin_id)
```

An update replaces the Bundle's entire list and removes every plugin left out. Uploading a plugin or changing its contents is a job for the Plugins API.